Zoom QSS (Quality of Service Subscription) data, which is near real-time QoS telemetry for Zoom Meetings, Webinars and Phone, can be integrated with other systems. The partner-built Zoom plugin for Claude names five options: Splunk, Datadog, Grafana, custom dashboards and ITSM tools. The list appears in the plugin's QSS monitoring use case in Anthropic's knowledge-work-plugins repository on GitHub.